**Delete User Profile (Claude API)**

Delete User Profile is the Claude API endpoint that removes one user profile. It uses the HTTP `DELETE` method on this path:

```
DELETE /v1/user_profiles/{user_profile_id}
```

The `{user_profile_id}` segment is replaced with the ID of the profile being removed, a string that begins with `uprof_`. The path holds one ID, so each call deletes a single profile. An application should stop sending the profile's ID before it calls the endpoint.